**My manager says anything Anthropic ships for login is generally available. Does that apply to signing in with Claude?**

No. Signing in with Claude, the Claude Platform feature that lets users log in to your OAuth app with their Claude account, is a Beta Service. That means it's prerelease software, provided under your agreement with Anthropic (the Commercial Terms of Service, for example) together with the Service Specific Terms.

Your manager should hear two practical consequences. Endpoints, parameters, and behavior can all change while the beta runs, so an integration that works today may need edits later. Anthropic also warns that the feature might not be suitable for production use, which your team should weigh before making it the login path that customers depend on.